A report of Claude Academy enrollments can be built from the Admin API with an Enterprise Admin API key. Whoever sets up that key should know that it will be able to see members' email addresses too, because they are part of what the permission exposes. The scope that grants this reading of enrollments and addresses together is named `read:academy`.